# Troubleshooting: a Claude Enterprise member's spend limit reverted, or did not

These entries concern per-user spend limits, which cap one member's metered spend for a period, as returned by the Claude API's beta organization endpoints.

**Symptom: a member's limit rose without any admin approving it.**
The member's increase request may have been approved under the organization's auto-approval setting. That setting lifts the per-user limit for the request's `period` by a fixed amount for the remainder of the period. Check the limit's read-only `auto_raise` field, which says when the raise expires. Only a Claude Enterprise member's per-user limit can carry an automatic raise.

**Symptom: `expires_at` has passed but the limit is still at the raised amount.**
Anthropic reverts the limit some time after the raise's `expires_at`, so the higher amount can outlast that timestamp.

**Symptom: an admin saved the raised amount again, and the limit still dropped.**
Writing the same amount leaves the raise in place, so the revert goes ahead.

**Symptom: `auto_raise` turned `null` and the limit never reverted.**
Someone probably set the limit to a different amount before the revert, either through the API or in claude.ai. That ends the raise for good and cancels the revert. A later write that restores the raised amount does not bring the raise back.

**Symptom: `auto_raise` is filled in again after having been cleared.**
An automatic approval in a later period can start a new raise on the same limit.